**Reporting a conversion the tool doesn't know**

A unit converter built as a Claude Agent SDK custom tool may be asked for a pair of units missing from its table. The failure should not look like an ordinary result, so the handler names the problem in a text block and flags the result, which lets Claude explain it to the user. In the TypeScript code below, `fn` is the conversion function found for the pair, if any. The flag is `isError: true`, spelled `"is_error": True` in Python.

```typescript
if (!fn) {
  return {
    content: [
      {
        type: "text",
        text: `Unsupported conversion: ${args.from_unit} to ${args.to_unit}`
      }
    ],
    isError: true
  };
}
```